A QA engineer reviewing a teammate's MCP server wants to know exactly what Claude receives for a date input, since the Python code uses a `date` type. The tool, written with version 2 of the MCP Python SDK, begins like this:

```python
@mcp.tool(annotations=ToolAnnotations(read_only_hint=True))
async def find_available_rooms(
    day: date, hour: int, people: int = 1
) -> dict[str, Any]:
```

The SDK translates the function into a JSON tool definition, and Claude gets that definition in place of the code. Three translations matter for her review:

- `day: date` becomes `{"type": "string", "format": "date"}`.
- `hour: int` becomes `{"type": "integer"}`.
- `ToolAnnotations(read_only_hint=True)` becomes `"annotations": {"readOnlyHint": true}`.

The two input types appear under `properties` in the definition's `inputSchema`. The annotation is spelled `read_only_hint` in Python and `readOnlyHint` in the JSON.